Claude Fable 5.2 and Claude Mythos 5.2 thinking blocks were tied both to those models and to an account when the models launched on November 9, 2026. No other model read the blocks, so the API dropped them on a switch to another model and returned no error, which was a breaking change from Claude Fable 5.1. The blocks also worked only in the account that produced them or in an account linked to that one.